A bike-share company tags rider feedback with Claude Haiku 5.5. One pull request makes the model reply straight away instead of reasoning first, and the reviewer leaves a question: does this switch fall under different data-handling terms?

The switch is turning off thinking, which on Claude Haiku 5.5 means sending `thinking.type` as `"disabled"` at `high` effort or lower. On the Messages API, where the applicable endpoint is `/v1/messages` with `thinking`, the feature is eligible for both HIPAA readiness and zero data retention.

Two qualifiers belong in the author's reply. Zero data retention eligibility comes with restrictions for the models classed as Covered Models. On the HIPAA side, thinking titles are a separate item that is not eligible: a HIPAA-enabled organization that sends the `thinking-display-titles-2026-12-01` beta header gets a 400 error.